**Checking whether a tag key extends to chats and sessions**

A project tag key may also be allowed on chats and sessions, and an administrator can check this for each key through the Claude Admin API for project tags (beta, eligible Claude Enterprise organizations). Archived keys never report this permission, since the value stays `false` for as long as the key is archived. The answer is in a boolean on the `BetaProjectTagKey` object named `allow_on_chats_and_sessions`.